Before a ceramics retailer's back-office tool can go live, its developer drafts a checklist. The tool has two jobs in the company's Claude Enterprise organization: copying activity records into a searchable archive and charting weekly usage. Her first draft begins with "create the credential," and that order is wrong.

Both jobs run on an Enterprise Admin API key, whose scopes decide what it can reach, and both kinds of scope she wants have a step that comes earlier. Compliance API scopes, which cover the activity records, require the Compliance API to be enabled before the key is created. The `read:analytics` scope, which covers the usage chart, requires access to the Claude Enterprise Analytics API first. Her revised checklist reads: enable the Compliance API, get access to the Claude Enterprise Analytics API, and only then ask the primary owner to create the key in claude.ai.